**Field map: where each piece of Purview label data appears**

Three places in the Compliance API can return `purview_sensitivity_labels`, the field holding the Microsoft Purview sensitivity labels that a file had at upload (in beta for Claude Enterprise). They don't return the same things.

| Place | Files in chats | Project files | `label_name` |
| --- | --- | --- | --- |
| Get file metadata | Can show labels | Always absent or `null` | Can be returned |
| `files` entries of Get chat messages | Can show labels | Always absent or `null` | Can be returned |
| Activity Feed upload activities | Can show labels | Might show labels | Not returned |

The upload activities are `claude_file_uploaded`, `claude_project_file_uploaded`, and `claude_project_document_uploaded`. When metadata for a project file lacks the field, the file may still be labeled, and these activities are where to look.

Inside the field, each element of the `labels` array has this shape:

```json
{
  "label_id": "1e5447a7-0548-4856-b1af-4c253c3ad016",
  "entra_tenant_id": "f44a5b26-9898-45b5-9cf1-e62a1a758d3c",
  "set_at": "2026-09-30T14:02:11Z",
  "has_protection": false
}
```

Only `label_id`, the label's GUID, is guaranteed. The rest may be `null` or left out, which makes `label_id` the value to join on across the three places.

`label_name` is a weaker key. It is whatever name the file stores, and it may not match the display name in Microsoft Purview. Uploads from before December 9, 2026, lack it, and some later files never stored one. Listing your labels in Microsoft Purview gives the display name for each `label_id`.

None of the three places has labels for certain content that Claude receives only as text. Examples are connector text from Claude connectors, Word and PowerPoint files in a claude.ai project, and Word and PowerPoint files in a chat where code execution is off.